**Ordering turns and checking trace parents in Claude Code**

When an application launches Claude Code through the Agent SDK or `claude -p` and passes `TRACEPARENT`, the turn's `claude_code.interaction` span in the beta trace can show whether it joined the caller's trace. A value of `env` confirms it did and `none` says it started a new trace; the attribute is `parent.source`. The same span also has a 1-based running number for interactions that follows the Claude Code process, not the session, and that number is `interaction.sequence`.